**Briefing: how the employment-legal plugin keeps matters apart**

The matter-workspace skill in the `employment-legal` plugin of Anthropic's claude-for-legal repository gives each client engagement, or matter, its own folder. Four of its rules govern how matters relate to one another.

**Reading across matters.** The skill's instruction to Claude is never to read across matters, with one exception: the setting `Cross-matter context` is `on` in the practice-level CLAUDE.md, the plugin's practice profile.

**Confidentiality level.** When a matter is opened, the intake interview records one of three levels, which are standard, heightened and clean-team. Choosing heightened prompts extra care in cross-matter settings.

**Closing.** Running `/employment-legal:matter-workspace close <slug>` archives the matter. Its folder moves from `matters/<slug>/` to `matters/_archived/<slug>/`, and the close date is logged in the matter's `history.md`. Archiving is not deletion: a closed matter is inactive but can still be read for retention and conflicts purposes.

**Naming.** Every matter is identified by a slug, written in lowercase with hyphens, as in `acme-msa-2026` or `vendor-xyz-nda`. Before creating a matter with `new <slug>`, Claude is told to look for the slug in two places, `matters/<slug>/` and `matters/_archived/<slug>/`, and to ask the user to pick a different one if it appears in either. A closed matter's name therefore counts as taken during this check. If a slug is nonetheless reused across archived and active matters, the archived one is preserved under `_archived/<slug>/`.